The model behind the vast majority of autonomous work on the Athena Intelligence platform is Claude, according to the customer case study Anthropic published about the startup. Athena pairs an autonomous agent with an AI-native workspace for knowledge work, and in each of its major workflows the core intelligence layer is provided by Claude.